A Java build that calls Claude on the `bedrock-runtime` endpoint of Amazon Bedrock holds two Anthropic dependencies within version 2.x. In Gradle the version string is `2.+`. In Maven the range is `[2.0.0,3.0.0)`, applied to `com.anthropic:anthropic-java` and to `com.anthropic:anthropic-java-bedrock`:

```xml
<dependency>
    <groupId>com.anthropic</groupId>
    <artifactId>anthropic-java</artifactId>
    <version>[2.0.0,3.0.0)</version>
</dependency>
<dependency>
    <groupId>com.anthropic</groupId>
    <artifactId>anthropic-java-bedrock</artifactId>
    <version>[2.0.0,3.0.0)</version>
</dependency>
```